**Why so many brackets just to say "Review the auth module" to a Claude Managed Agents session?**

Two of the fields are lists. An instruction travels as an event, and the Python method takes `events` as a list. Inside it, a `user.message` event has `content`, which is a list of blocks, such as a `text` block holding your words:

```python
client.beta.sessions.events.send(
    session_id=session.id,
    events=[
        {
            "type": "user.message",
            "content": [{"type": "text", "text": "Review the auth module"}],
        }
    ],
)
```

`session_id` names the session that receives the instruction. If you want to watch the response, open the session's event stream before this call, since the stream delivers only events that occur after it opens.